An IT administrator at a university, Ruth, emails staff each term asking them to review which tools their recurring Claude jobs may use unattended. Few reply. She would rather have those permissions lapse on their own.

In Claude Desktop on 3P, `mcpScheduledTaskApprovalLifetimeDays` makes standing MCP tool approvals on scheduled tasks expire. It takes a whole number of days from `1` to `3650`:

```json
{
  "mcpScheduledTaskApprovalLifetimeDays": 30
}
```

With `30`, the option in the prompt reads **Allow for 30 days**. The approval lasts 30 days from the moment the user chooses it, and after that the task asks again. Ruth should choose a value comfortably longer than the time between a task's runs. The key requires Claude Desktop 2.7032.0 or later, so she adds it only after her devices run that release.